The four Plugins API scopes differ in how many Claude Enterprise organizations a key can reach. `read:plugins` and `write:plugins` work solely on the organization where the key was created. `read:org_audit` and `read:compliance_org_data` go further when the key was created for all linked organizations, meaning the Claude organizations joined under one parent. Such a key can also read any linked organization that has access to the Plugins API.